**`ToolUseCaller` (Claude Messages API)**

`ToolUseCaller` is a union type in the Claude Messages API that records which party invoked a tool call: the model directly, or a server tool on its behalf. It has three variants. `DirectCaller` stands for a tool invocation that comes directly from the model. `ServerToolCaller` stands for an invocation generated by a server-side tool. The third variant is `ServerToolCaller20260120`.

```
ToolUseCaller = DirectCaller or ServerToolCaller or ServerToolCaller20260120
```